Finding out which workspaces a service account belongs to takes a GET request to /v1/organizations/service_accounts/{service_account_id}/workspaces. The Anthropic Go SDK returns the memberships as `*pagination.PageCursor[anthropic.BetaServiceAccountWorkspaceMember]` from the beta method `client.Beta.Organization.ServiceAccounts.Workspaces.List`. The caller identifies the account with a `serviceAccountID` string and supplies a params value. In the example, `client` is the SDK client and `ctx` is a `context.Context`.

```go
// params is an anthropic.BetaOrganizationServiceAccountWorkspaceListParams
members, err := client.Beta.Organization.ServiceAccounts.Workspaces.List(ctx, serviceAccountID, params)
```